**I was about to export a week of production traffic, thousands of chats, to find where Claude Sonnet 5.5 loses its earlier thinking. Overkill?**

Yes. Ten to thirty captured conversations are enough to find preserved-thinking breaks, meaning places where your harness edits earlier content and invalidates the `thinking` blocks after it. The same set later serves as the test slice you replay against the Claude API. Coverage matters in choosing them. Where your product has these behaviors, include a conversation long enough to trigger compaction or truncation, one in which a plugin or tool connects partway through the session, and one that was resumed from storage or after a restart. Fill the rest of the sample with normal conversations.